`POST https://api.anthropic.com/v1/agents` creates an agent in Claude Managed Agents. The cURL request below sends four headers, including the `managed-agents-2026-04-01` beta header. It creates "Restricted Agent" on `claude-opus-5-6`, with the built-in toolset enabled by default, the `auto` permission policy, and `bash`, `web_fetch` and `web_search` disabled.

```bash
curl -X POST https://api.anthropic.com/v1/agents \
  -H "Content-Type: application/json" \
  -H "x-api-key: $ANTHROPIC_API_KEY" \
  -H "anthropic-version: 2026-10-21" \
  -H "anthropic-beta: managed-agents-2026-04-01" \
  -d '{
    "name": "Restricted Agent",
    "model": "claude-opus-5-6",
    "tools": [
      {
        "type": "agent_toolset_20260401",
        "default_config": { "enabled": true, "permission_policy": { "type": "auto" } },
        "configs": [
          { "name": "bash", "enabled": false },
          { "name": "web_fetch", "enabled": false },
          { "name": "web_search", "enabled": false }
        ]
      }
    ]
  }'
```